The no-PHI record is Anthropic's record that an organization doesn't process protected health information (PHI), and it figures in planning for Enterprise Frontier Safeguards (in beta) on Claude Platform. A company with both a Business Associate Agreement (BAA) and Legacy Zero Data Retention (ZDR) should keep this record off its current organization, which might already hold PHI. The company should not answer **No** to that organization's PHI question, link it from another organization, or request the record.